Whether a request with edited history is rejected with the preserved-thinking 400 cannot always be predicted. On any model other than Claude Mythos 5.1, Claude Mythos 5.2, Claude Fable 5.2, Claude Sonnet 5.6 and Claude Opus 5.6, the error may appear or may not, subject on Bedrock and Vertex to the date of first use. This open outcome applies to requests that omit the setting for prefix-check failures, which are changes ahead of a replayed `thinking` block. That setting is `prefix_mismatch_behavior`.